Cowork (local mode) tasks in Claude Desktop that used to reach outside hosts, such as a package registry, can lose that access when a Claude Enterprise organization changes its HIPAA setup. **Allow network egress** gets switched off, unless an Owner accepted its terms, and other settings may go off too. The trigger is applying the unified HIPAA configuration, whether for the first time or by moving from the earlier one. Ask an Owner to turn the toggle back on under **Code execution** if tasks need those hosts.